compare-keywords is one of the five skills in Keyword Research for Etsy, a plugin in the Claude marketplace. Given a list of Etsy keywords or tags, it compares them on two measures, estimated searches and competing listings, and then says which to keep, swap or drop. The plugin's listing says to use it when a seller pastes tags or keywords, or asks which one is better.